Signal per token is the criterion for choosing which eval or slice to hill-climb on when improving a Claude-powered app and several are available. Pick the one with the most. Three properties define it: the mechanism being tuned actually drives the score, run-to-run variance is low at small rep counts (few repeated runs), and the mechanism is inspectable, so that the reason a variant won can be seen.